`file_upload` is a member tool of the Anthropic Python SDK's browser toolset (`browser_toolset_20260801`) that stays off by default. Turn it on in `configs`, and pass a `confirm` callback (the member cannot be enabled without one) and a `file_policy`. Your driver class, `MyBrowser` below, must also implement `file_upload`. The `confirm` function takes a context and approves a call only by returning `True`. The member lets the page being browsed read files from the browser host.

```py
from anthropic.tools.browser import BetaLocalFilePolicy

browser = MyBrowser(
    backend,
    configs={"file_upload": {"enabled": True}},
    confirm=confirm,
    file_policy=BetaLocalFilePolicy(upload_roots=["/task/uploads"], download_dir="/task/downloads"),
)
```